**Q: Advisor calls happen off to the side while the main Claude model keeps working, right? I wasn't planning to count them in my timing estimates.**

Count them. When you pair an executor (the model doing the task) with an advisor (the model it consults), each consultation sits on the task's critical path, and those consultations are the latency cost of the pairing. That amounts to about one or two extra frontier-model calls per task.

Anthropic's internal agentic-coding benchmark gives two measurements, both with Claude Fable 5.1 advising. The Claude Opus 5.5 executor, run September 19 to 20, 2026, requested 1.39 consultations per attempt and received 1.35. The August 2026 pairing, a Claude Opus 5 executor with a pre-release Claude Fable 5.1 snapshot, averaged about two per attempt.